A sales director notices that renewal assessments differ from rep to rep. Each person tells Claude which dashboard to check, how to score risk and how to lay out the answer, and each phrases it differently.

Claude can handle many such workflows from detailed instructions alone. The cost is that criteria, sources and output format get restated every session, and the output might vary depending on who gives the instructions. A Claude plugin, available on all paid plans, packages the workflow into skills that anyone on the team can run:

```
/renewal-score Meridian Health
```

In this custom skill, the scoring criteria are stored, and connectors (links to tools) pull from the CRM and analytics dashboard. Quality stays consistent whether a senior rep or a new hire runs it. A finance team could likewise build `/monthly-close`, and a legal team `/due-diligence`.